**First time handing Claude real work. What should I put in my request so I get something usable?**

Describe what you need the way you'd brief a colleague. In the new Claude experience, which merges Claude Cowork and chat, results are better when the request includes three things:

- **Desired outcome:** what you want to end up with, like "a one-page summary" or "a spreadsheet with a tab for each region."
- **Format:** how it should be delivered, like a Word document, a slide deck, or a message to paste into Slack.
- **Inputs:** the files, links, or apps Claude should work from.

For example: "Using these five interview notes, write a one-page summary as a Word document." The experience is rolling out on Pro, Max, and Ultra plans, and Team and Enterprise have it where Chat and Cowork unified is turned on.